Priya runs operations for a small logistics firm and writes TypeScript on the side. She wants a script that hands a task to Claude Code and reads back the results as they come, instead of pasting prompts into a terminal by hand every morning.

The TypeScript Agent SDK is the package for this job. It gives her program a `query()` function for interacting with Claude Code, and it is published on npm under the name `@anthropic-ai/claude-agent-sdk`. She adds it to her project with one command:

```bash
npm install @anthropic-ai/claude-agent-sdk
```

After that, her code can import from the package:

```typescript
import { query } from "@anthropic-ai/claude-agent-sdk";
```

The install also pulls in a native Claude Code binary for her platform as an optional dependency, so in most cases this single command is all the setup that she needs.